**What an idle signal is good for when Claude Managed Agents async tools are on**

Claude Managed Agents reports an idle session in two ways: the `session.status_idle` event on the session's stream and the `session.status_idled` webhook. In a session created with `async_tools={"type": "enabled"}`, where the agent keeps working during tool calls, decide what to build on these signals by asking what the client needs to learn.

**Is a tool call waiting for me?** An idle can't be relied on for this. The status stays `running` as long as anything else can continue, so a waiting call might never bring an idle event. Respond to the tool-use event itself when it arrives.

**Can a webhook tell me instead?** It has the same gap, since `session.status_idled` might never fire for that call. A client built on webhooks needs a second channel: it keeps a stream open, or it lists the events of sessions that are `running`.

**May I leave the stream loop?** Here the idle remains the right signal. The idle-break gate, the rule for exiting on an idle, works as it does without async tools. At `requires_action` the loop continues reading, and at any other idle it stops.

Because the stream is what announces new calls, the loop that reads it must not stall. Suppose a custom tool transcodes a video for several minutes. Run inside the loop, it blocks every event behind it, including other calls that need answers. Start slow tools in the background and return to reading. A blocking prompt for user input stalls the loop in the same way, so a chat client reads that input somewhere else.